Dozens of tools have piled up in the agent that a university IT administrator built on Claude. Several overlap, some do five jobs at once, and he can no longer explain what each is for. He assumes that adding more will make the agent more capable.

Agents work best with a small number of simple, well-defined tools. Claude Code and Computer Use are both designed that way: each has a focused toolset in which every tool has a clear purpose. When Claude Code added a test in one Claude Academy example, its calls did just three kinds of work, namely reading files, updating a file and running tests. Computer Use tests web applications with plain actions such as "screenshot", "left_click" and "type".

The administrator's next step is to shrink his list, dropping overlapping tools and narrowing the rest until each has one purpose he can state clearly.